The Salesforce MCP Server has a second audience besides knowledge workers: builders. According to its listing in the Claude marketplace on claude.com, where it appears as the Beta plugin Salesforce Headless 360, builders can use the server to configure and customize Salesforce. This is stated separately from the knowledge-worker tasks in the same listing, such as summarizing cases and drafting updates.